# Code review: secret rotation script for a Claude Tag bundle

This shell script rotates the secret of a `bearer` credential with the Claude Tag API, a beta API for Claude Enterprise organizations. A credential sits in a bundle and lets Claude call a service without seeing the secret. The author reports a `404` with no error code, and notes that the key has only `read:claude_tag`.

```bash
curl -X POST \
  "https://api.anthropic.com/v1/organizations/claude_tag/bundles/$BUNDLE_ID/credentials/$CREDENTIAL_ID" \
  -H "content-type: application/json" \
  -H "x-api-key: $ANTHROPIC_API_KEY" \
  -H "anthropic-version: 2026-10-21" \
  -d @- <<EOF
{
  "auth": {
    "type": "bearer",
    "headers": [
      {"name": "Authorization", "value": "Bearer $NEW_BILLING_API_KEY"}
    ]
  }
}
EOF
```

**Comment 1: the beta header is missing.** All Claude Tag API endpoints return `404` to a request that lacks it. Add this line:

```bash
  -H "anthropic-beta: experimental-claude-tag-2026-10-21" \
```

If a codeless `404` persists afterwards, verify `BUNDLE_ID` and `CREDENTIAL_ID`.

**Comment 2: the key can't write.** `read:claude_tag` covers `GET` requests. This is a `POST`, which, like `DELETE`, requires `write:claude_tag`, so expect `api_key_scope_missing` once the header is fixed. The script should also read the credential before rotating, to see whether someone changed its hosts or settings, so it needs both scopes. Ask the primary owner, the only person who can create the key, and restrict access to it, as the write scope can alter credentials and network access that people added in claude.ai.

**Comment 3: a note for later edits.** The body includes the secret, as it should. If someone reuses this script to add a host or to change a setting in `auth`, the secret has to stay in the request. Without it, those updates fail with `credential_auth_required`.